**Canopy build plan: entrances and loading states**

The Canopy build plan (`prompts/canopy/BUILD_PLAN.md`, in Anthropic's archived `riv2025-long-horizon-coding-agent-demo` repository) calls for orchestrated entrance animations in the JIRA-like app. On page load, cards enter in a stagger with a 50ms delay each, and board columns slide up with a 100ms delay each. The plan also lists three loading states: skeletons with a shimmer animation on placeholder shapes, a spinner that is a rotating circle (1s infinite), and a progress bar with a smooth width transition.